Over 300 third-party connectors, used by millions of people every day: those were the figures Anthropic gave on June 8, 2026 in its post "Observability for developers building connectors". They describe the Claude directory, which lists connectors built on the Model Context Protocol (MCP). Both the count and the usage claim are Anthropic's own and reflect the directory as of that date.